"Claude for nonprofits" is a collection on Claude Academy that gathers courses, guides and workflows for two audiences: nonprofit staff and nonprofit admins. Its stated aim is to make a small team go further. The topics run from grant research and donor outreach to impact reports and volunteer programs, and the collection also covers setting up Claude for the organization. It is found at academy.claude.com/collections/nonprofits.